A first-year analyst links interest expense to the year-end loan balance, and Excel warns that it can't calculate. After he patches that, one loan is repaid down to minus two million.

Both problems appear in the common-errors list of the lbo-model skill, found in the model-builder plugin of Anthropic's financial-services GitHub repository. A circular reference stops an LBO (Leveraged Buyout) model from calculating. Interest affects cash flow, cash flow drives paydown, and paydown sets the ending balance, so interest on the ending balance loops back on itself. The skill's fix is to use beginning balances for interest-type calculations, which breaks the circle.

Negative balances where none are possible come from paying or using more than is available. The skill fixes these with MAX(0, ...) or MIN functions, used appropriately.